A museum audio-guide company already has its own parser that converts reply bodies into the format its devices play. For scripts written by Claude, the developer wants to feed the untouched HTTP body into that parser rather than receive an object that has already been decoded.

In the Anthropic TypeScript SDK, `.asResponse()` does this. Called on the `APIPromise` that most methods return, it hands back the raw `Response` from `fetch()` as soon as the headers of a successful response arrive. It doesn't read the body, which leaves room for custom parsing or streaming logic.

```typescript
const response = await client.messages
  .create({
    max_tokens: 1024,
    messages: [{ role: "user", content: "Describe this exhibit." }],
    model: "claude-opus-5-6"
  })
  .asResponse();
console.log(response.headers.get("X-My-Header"));
console.log(response.statusText);
```

An error status makes `.asResponse()` throw an `APIError`. Code that wants parsed data alongside the headers uses `.withResponse()` instead.